**New here. Where do I go to set up Claude for myself in our Slack channels?**

You don't set it up yourself with Claude Tag. Setup happens on the admin side, and the per-user setup of the earlier Claude in Slack no longer applies. Under the old version, each user linked a claude.ai account individually. With Claude Tag, an Owner sets it up once, and an admin decides what Claude can reach in each channel.

The admin works from `claude.ai/admin-settings/claude-tag`, pairs the workspace, and adds connections such as GitHub, because Claude Tag starts with no access of its own. If you linked your claude.ai account earlier, that connection stays and runs your one-to-one direct messages.